What a federated Claude API token can do is the overlap of two limits. One is `oauth_scope` on the federation rule, and the other is the targeted account's role in the organization. Creating the account grants nothing by itself, as workspace memberships and federation rules supply its powers. With the Anthropic Terraform provider, an `anthropic_service_account` gets the `developer` role unless you set the optional `organization_role` argument.